In the `oss-review` skill of Anthropic's ip-legal plugin (claude-for-legal repository), the permissive bucket holds MIT, BSD-2-Clause, BSD-3-Clause, Apache-2.0, ISC, Zlib and Unlicense. Their key obligations are attribution and preserving the license text, and Apache-2.0 adds a patent grant and a NOTICE requirement. A separate public domain / dedication bucket lists CC0, Unlicense and WTFPL. The skill says these typically carry no obligations, though some are contested in jurisdictions that don't recognize dedication to the public domain.